**Q: Reviewing a colleague's Claude Managed Agents config, I found `{"type": "advisor"}` in the multiagent roster. What is that entry for?**

It gives the session an advisor, a feature added on August 7, 2026. An advisor is a model that the session's primary thread can consult in the middle of a turn for strategic guidance. The entry lives in the agent's multiagent roster, and its `model` names which model gets consulted.

As the reviewer, check that `model` value against the model the agent itself runs on. The advisor has to be at least as capable as the agent's own model, so a less capable one doesn't qualify. Note also who does the asking: the consultation is described for the session's primary thread.